**Why typing an approval changes nothing**

A store manager trying the merchant demo from Anthropic's anthropics/commerce-agents repository asks the merchant agent to change a price, then types her approval into the chat. The change stays pending, and she wonders whether the demo is broken.

It is behaving as configured. Every merchant write in this repository is staged until a person approves it, and the variable `MERCHANT_REQUIRE_HOST_APPROVAL`, read in `demo_common/host.py`, decides what counts as approval. Its default is `1`, which requires the button on the preview card. She presses that button to apply the change.

If the colleague hosting the demo wants an approval typed in chat to apply a change, he sets the variable to `0` before the API starts:

```bash
MERCHANT_REQUIRE_HOST_APPROVAL=0 python scripts/run_demo.py retail
```

Nothing in these demos changes a live listing.